Revoking one agent's access without affecting other deployments is easy, Anthropic says, when agents do not share a key. The same design lets an enterprise trace an individual agent across systems and grant it only the access required, because access is scoped to that agent's permissions. These properties come from Workload Authorization Grant (WAG), the open OAuth-based standard that Anthropic began supporting in beta in Claude Tag and Claude Managed Agents on December 8, 2026.